**Reading the feature details for Claude's PDF support, I see a "ZDR" entry. What does it say, and does it apply no matter which model I call?**

ZDR is short for zero data retention, and PDF processing with Claude is marked as eligible for it. The eligibility comes with one qualifier: restrictions apply to Covered Models. That means the answer depends on the model in your request. If the model you call is one of the Covered Models, look up the restrictions for that group before assuming that PDF requests get the same ZDR treatment. An accurate one-line summary is: "PDF support is ZDR eligible, with restrictions for Covered Models."